**Claude Code's text looks scrambled in my VS Code terminal, with odd broken characters all over the place. What should I try?**

Try turning off terminal GPU acceleration, or run `/terminal-setup` in Claude Code. Those are the two remedies for garbled glyphs that Claude Code itself suggests: version 2.1.161, released June 2, 2026, added a VS Code tip recommending them. The command route works because an earlier release, 2.1.157 (May 29, 2026), made `/terminal-setup` disable GPU acceleration in the VS Code integrated terminal to prevent garbled-text rendering. You can pick either one, changing the setting yourself or letting the command handle it.